**Q: My CFO wants hard numbers from a named company before we fund an AI rollout in sales. What did Cox Communications report?**

Anthropic's September 15, 2026 article "Building an AI-native revenue organization" gives these figures for Cox Communications. The company reported a 7x return in its first year of AI investment. It also cut the cost of validating and enriching sales leads by 86%, and accuracy rose from 18% to 97%. When presenting these to a CFO, keep the scopes apart: the 7x figure is Cox's own reported return on its first-year AI investment, while the 86% reduction applies specifically to the cost of validating and enriching leads.